Lena, a DevOps consultant, is setting up Claude in GitLab pipelines for two clients. One pays Anthropic directly, while the other buys through its existing AWS agreement. She assumed that she had to request an Anthropic key for both.

Only the first client needs one. In Claude Code for GitLab CI/CD, a beta integration maintained by GitLab, `ANTHROPIC_API_KEY` is required for the Claude API and is not used for Amazon Bedrock or Google Cloud's Agent Platform. Those providers rely on provider-specific environment variables. The AWS client's Amazon Bedrock job uses variables such as `AWS_REGION`. A job on Google Cloud's Agent Platform would use project and region variables, for example:

```yaml
variables:
  CLOUD_ML_REGION: "us-east5"
  CLAUDE_CODE_USE_VERTEX: "1"
  ANTHROPIC_VERTEX_PROJECT_ID: "$GCP_PROJECT_ID"
```

For cloud credentials, provider-specific OIDC is recommended where possible, because it avoids long-lived keys.